**Q: I've moved cities and want the daily brief on local time. A colleague says I have to update the time zone in two places. Is that so?**

Your colleague is right. The daily-brief Managed Agents quickstart (anthropics/claude-quickstarts) uses the time zone in two ways. The cron, the schedule that starts each run, fires in the `timezone` set in `agents/daily-brief/deployment.md`. Separately, the deployment's first message, which is the body of that same file, tells the agent which zone to use for dates. Change both together so that the schedule and the agent's dates refer to the same zone.